**The task primitive in MCP proposal SEP-1686**

SEP-1686, titled "Tasks", is a Standards Track proposal for the Model Context Protocol (MCP) created on 2025-10-20. It introduced two things: the *task primitive*, which augments an ordinary request such as a tool call, and the *task ID*, which a client uses to ask about that request's state and results. Together they enable call-now, fetch-later execution: the client starts the work at one moment and collects the result at another.

The proposal is now a historical record of the experimental tasks feature that shipped in the `2025-11-25` specification. The draft specification takes tasks out of the core protocol and places them in the `io.modelcontextprotocol/tasks` extension, described in SEP-2663. For authoritative requirements, implementers consult the current specification.

One alternative was to track long-running operations with MCP resources, for example a resource that reports an operation's status. SEP-1686 presented tasks as a first-class replacement for such conventions: a standardized, protocol-level mechanism with consistent semantics, usable by any client without the host application learning each server's private scheme. It did not forbid the resource approach. Servers that prefer resource-based tracking, or already rely on it, could keep it.

The proposal also stated that it introduced no backward incompatibilities, and it gave four guarantees:

- An existing request works identically whether or not it carries task metadata.
- A server that does not understand tasks processes the request normally.
- Protocol version negotiation is not required.
- Capability declarations are not needed.